**Step 13 of supplier-quote-request: recommend, never award**

Step 13 of the supplier-quote-request skill, from the Claude for Manufacturing plugin, produces a recommendation with reasons for and against, and it never awards the business. Selection belongs to the buyer. Once the buyer has stated both a decision and their name, the skill writes the selection record showing who decided and when. If the sourcing event was triggered by a quote, the awarded bid is passed to the `quote-build` skill as a sourced outside-processing line.